**401 responses after a Zoom revocation**

A 401 status comes back on all Zoom API requests that use a revoked token. Refreshing with the user's existing refresh token is not a way around it, because that token is invalidated at the same instant as the access token, with no delay. The partner-built Zoom plugin's token-lifecycle guide, in anthropics/knowledge-work-plugins, lists these as the effects of revoking a token through `https://zoom.us/oauth/revoke`.